**Q: We migrated a customer off their API key last week. Their request count in the Console is climbing, but spend is flat. Is something broken?**

That's the expected picture for Linked billing in the Claude Platform OAuth beta. After a customer moves from their own API key to Linked billing, their requests count toward the **Requests** figure for their profile on your User profiles page in the Claude Console. **Your spend** measures only your own cost for a profile's requests, and the customer is the one paying for these, so they add nothing to it. A rising **Requests** number next to an unchanged **Your spend** is consistent with requests that are billed to the customer.